The expression `client.beta().sessions().events().list(session.id()).autoPager()` has two uses with Claude Managed Agents (beta) in the Anthropic Java SDK. One is polling, where each listed event is read or printed. The other is reconnecting mid-session, where the ids of past events are gathered so that the live stream can skip them.

```java
// Polling
for (var event : client.beta().sessions().events().list(session.id()).autoPager()) {
    System.out.println(event.type() + ": " + event);
}

// Reconnecting: run inside the already opened stream block
var seenEventIds = new HashSet<String>();
for (var past : client.beta().sessions().events().list(session.id()).autoPager()) {
    Optional<Map<String, JsonValue>> obj = past._json().orElseThrow().asObject();
    seenEventIds.add(obj.orElseThrow().get("id").asStringOrThrow());
}
```